**Worked example: a terminal demo with Video Creation Skills**

Suppose a developer maintains a command-line tool and wants a narrated demo of it. The developer turns to Video Creation Skills, a plugin for Claude. Going by the plugin's marketplace listing on claude.com, the job involves the following.

The brand kit comes before anything else. Video Creation Skills builds it first, so the developer's demo is made only after the kit is in place.

Recording is the part specific to a product demo. The plugin records demos from a user's web app, macOS app or terminal. Because this product runs at the command line, the terminal is the place to record from. Had the product been a browser application or a macOS desktop program, one of the other two options would have applied.

The demo also needs a voice. By default, the plugin narrates with a free local voice, and the developer can leave that default alone. A paid voice is possible, but on a condition: the plugin uses one only after the user approves the cost. If the developer gives no such approval, no paid voice is used.

Review and export complete the job. The listing states that the plugin reviews every video against automated quality gates, which are checks applied automatically, and the terminal demo is no exception. The listing gives MP4 as the export format, so the developer receives the demo as an MP4 file.